A bulk product-description tool for a furniture retailer paces its jobs by reading, from each response, how many requests it is allowed in total. It looks up `x-ratelimit-limit-requests`. On the first trial with Claude through the OpenAI Python SDK, the lookup finds nothing and the scheduler falls back to a guessed number.

The Claude API's OpenAI SDK compatibility layer, which serves official OpenAI SDK clients at `https://api.anthropic.com/v1/`, does not return `x-ratelimit-limit-requests`. It reports the request limit under another name, `x-ratelimit-requests`. Changing the header name in the scheduler replaces the guess with the real value.

The neighbouring headers keep their OpenAI names: `x-ratelimit-remaining-requests` and `x-ratelimit-reset-requests` are both fully supported. The limits themselves follow Anthropic's standard limits for the `/v1/messages` endpoint.